**Q: The analyzer's proposed diff for my Claude app has five hunks. I like three. Can I keep those and revert the rest after the eval run?**

Treat the patch as a unit. In eval hill-climbing, each round tests one change: a single hypothesis about why cases fail, delivered as one unified diff. The diff can touch several places, so five hunks is fine, provided every hunk serves the same failure behavior. After the run, the patch is kept whole or reverted whole.

Before running, check each hunk against the behavior the analyzer subagent named. A hunk that addresses something else is an unrelated fix bundled in and doesn't belong in this round. If all five serve the one behavior, they are one root-cause fix.